Before bulk-uploading an archive of scanned documents for Claude to read, a developer should run two checks. Is any single file bigger than 500 MB? Would the organization's stored files, old and new combined, go past 1 TB? A yes to either question means the plan exceeds a Files API limit, since 500 MB is the maximum file size and 1 TB is the total storage per organization.